A 404 error inside a status webhook handler has a specific meaning for a platform offering Enterprise Frontier Safeguards (EFS): the user profile it tried to retrieve has been deleted. When the retrieval succeeds, the handler bases its action on the profile's `programs.efs`, bearing in mind that this status may be more recent than the event. The handler makes that retrieval every time a `user_profile.program_status_updated` event arrives, and it learns which profile to request from `data.user_profile_id`.